Samuel supports a small team on Ubuntu desktops. One developer reports that Claude's shell commands aren't being confined because the operating system blocks bubblewrap, and Samuel needs an order of fixes to try.

The feature is Bash sandboxing in Claude Code, and the obstacle is Ubuntu's AppArmor restriction on user namespaces. Step one is adding an AppArmor profile for bubblewrap. Samuel skips that step if managed settings set `sandbox.bwrapPath` to any path other than `/usr/bin/bwrap`. While the profile is installed, other programs can also use bubblewrap to bypass the restriction.

If bubblewrap is still stopped, step two is to run the following command and restart Claude Code:

```bash
sudo sysctl -w kernel.apparmor_restrict_unprivileged_userns=0
```

This second fix is broad. It turns the restriction off for every program on the machine, not only Claude Code, and it lasts until the computer restarts.